A recipe-planning app wraps every Claude API call in a loop that tries again five times on any failure. When something breaks, users wait through all five attempts and still see an error, because some failures never clear on a second try.

The Claude API has six status codes that are not retryable:

| Code | Error type | Common cause |
| --- | --- | --- |
| 400 | `invalid_request_error` | Invalid request format or parameters |
| 401 | `authentication_error` | Invalid or missing API key |
| 402 | `billing_error` | Billing or payment problem |
| 403 | `permission_error` | Not allowed for this credential |
| 404 | `not_found_error` | Unknown endpoint, or model not found or not available to the organization |
| 413 | `request_too_large` | Request exceeds size limits |

The loop should stop immediately on any of these six and report the error, so that the developer can correct the request, the credential or the billing problem.